Giving up 4.1 points of score (95% interval 2.9 to 5.2) bought a drop in average cost from $1.13 to $0.44 per research task for one Claude Opus 5.5 agent on the Claude API at its default `medium` effort. The median task was 60% cheaper and took 47% less time. The savings came from telling the agent that time matters and showing it a clock of elapsed seconds. Anthropic measured them on DRACO, whose 100 deep research tasks span 10 domains and are graded on a 0 to 100 scale with rubrics written by experts.